Interns at a biotech instrument maker get a new email address when they convert to full-time staff, and their history on the team's Claude activity chart drops to zero that day. The SIEM (security information and event management) query behind the chart joins on email.

The better primary key in a Compliance API activity is `actor.user_id`. It is a stable, opaque identifier for the user account that does not change when the email or display name changes, and it is consistent across every Compliance API endpoint and activity payload. Join it to the identity provider's stable user identifier. Keep `actor.email_address` for directory matching when a stable ID is unavailable.

Both fields are present when `actor.type` is `user_actor`, so the query should check that discriminator before reading either. Keyed on `user_id`, the converted intern remains one continuous record.